**Q: Where does the root-cause-capa skill get the content for the first few sections of an 8D?**

From the NCR, the nonconformance report. In the Claude for Manufacturing plugin, the root-cause-capa skill drafts the first three of the 8D's eight disciplines from it. D1 (Team) takes names from the NCR, namely who found the problem and who owns quality, and offers them as a proposed team that the owner edits. D2 (Problem description) is the quantified what, where, when, how many, and against which requirement. D3 (Interim containment) is the NCR's containment plan, given by location, with what has already been done.